**Briefing: your part in the first three On-Call Kit setup phases**

You are the person signing off setup of Anthropic's On-Call Kit (anthropics/oncall-kit), a reference implementation, not maintained, in which Claude investigates alerts in a Slack channel and humans decide on fixes.

Expect the same rhythm in every phase. A four-line briefing comes first and covers what happens, how long it takes, what changes and what the gate will ask. The work follows, and then a hard stop for your sign-off. No phase rolls into the next on momentum.

In Discover (Phase 0), your task is to confirm the capability map. A capability is an abstract need, such as metrics or the pager. Claude enumerates the connections attached to the channel, probes each for read access, and records the result in `STACK.md`.

Mine (Phase 1) begins with a scope-consent message. It states exactly which sources will be read, and exclusions are honored. At the end you receive:

- your team's failure classes
- playbook drafts with provenance tags, which say how many incidents support a claim, as in `(seen 2×, unverified)`
- a seeded `lessons.md`
- an alert-coverage report
- any routing conflicts or bus-factor findings

Everything on that list is a proposal, and nothing has been installed.

Interview (Phase 2) needs roughly 15 minutes of your time, for questions that only a human can answer. Be ready to set paging thresholds, for which values are suggested from alert history. You will also be asked about severity norms, routing and deploy windows, about escalation owners, the escalation timeout and its fallback, and about the alert-rule install mode. The result is a completed `ONCALL.md`, worth reviewing as a PR, and the gate is your sign-off on that policy.